**`workflow_run.created` without a matching end**

`workflow_run.created` announces a dynamic workflow run in a Claude Managed Agents (beta) session, and `workflow_run.status_ended` closes it. A run with the first event and not the second is open. This pairing is how a client rebuilds its set of open runs after a reconnect, because there is no endpoint that lists runs. The client lists the session's events with `types[]` set to those two event types and matches them by `workflow_run_id`.